# Code Review: Consolidating Per-Language Support Bots (Python SDK)

**Pull request summary.** The author wants to launch French and Korean customer support on the Claude Messages API. The description proposes a separate chatbot for each language and asks which setting activates languages other than English.

**Comment 1: no activation step exists.** Multilingual support, meaning Claude's ability to read and write many languages, is always on in the Messages API. Remove the to-do item about finding a switch.

**Comment 2: the model can stay.** The description asks whether `claude-opus-5-6` must be replaced with a multilingual variant. It does not, because every Claude model has multilingual support.

**Comment 3: merge the bots.** A single Claude support chatbot can serve customers in many languages. The app already lets users pick a language, so interpolate that choice into the system prompt instead of leaving Claude Opus 5.6 to infer it from the message:

```python
import anthropic

client = anthropic.Anthropic()

def reply(language, text):
    message = client.messages.create(
        model="claude-opus-5-6",
        max_tokens=1024,
        system=f"Always respond in {language}, regardless of the language the user writes in.",
        messages=[{"role": "user", "content": text}],
    )
    return message.content

print(reply("French", "How do I reset my password?"))
```

The system prompt is the most reliable place for this instruction, since it stays stable across every turn of a conversation.

**Comment 4: improve the prompt next.** General prompt engineering techniques for Claude raise the quality of multilingual output too, so apply them to this shared prompt. For more fluent replies, the prompt can also ask for "idiomatic speech as if it were a native speaker."

**Verdict.** Changes requested: one chatbot, with the language passed as a variable.